**Keeping the final say over an executive's schedule**

Luis is an executive assistant who has just linked Google Calendar to Claude. He is happy for Claude to look things up, but he wants to see every addition or deletion before it happens.

Once the Google Calendar connector is connected, Claude reads the calendar without asking by default. To approve each change himself, Luis checks three settings before he asks for a change:

* **Permission mode**: if his message box has this setting, he selects **Manual**.
* **Tool permissions**: on the Google Calendar connector, he keeps the tools that make changes at **Needs approval**, where they start.
* **Scheduled tasks**: each task has its own approval mode, so he selects **Manual** for any task that uses Google Calendar.

On Team and Enterprise plans, an Owner or Primary Owner can limit these choices.